**Q: What is the Confidence plugin in the Claude plugin marketplace?**

It is a plugin that brings Spotify Confidence into Claude Code. According to its marketplace listing, the Confidence plugin lets you manage Confidence feature flags, experiments and A/B testing directly from your editor, and it gives you access to migration tools for moving feature flags over from other platforms. The listing's one-line summary reads: "Access Confidence feature flags, experiments, and migration tools directly from Claude Code." The plugin reaches the Confidence platform through MCP servers, and it also offers documentation search and guided onboarding for new Confidence accounts.